A telecom analyst drafting a sector brief wants an example of a big American broadband company that has put AI to work, and first needs to know how large the company is and who owns it. Cox Communications fits. It is a family-owned company and the third-largest cable provider in the United States. It serves six million customers over a fiber-powered network that reaches roughly 12 million homes and businesses. Anthropic's customer Q&A on Cox, dated June 25, 2026, describes it as the largest privately-held telecom company in the US and lists two partners: Accenture and AWS. In her brief she should keep the two figures apart, since six million counts customers and roughly 12 million counts the homes and businesses the network reaches.